High demand across all users can briefly leave Claude unable to answer a chat message even though the system is working normally. Waiting a few minutes and trying again is the advised action. This temporary condition is called a capacity constraint, which differs from an outage, and Claude reports it as: "Due to unexpected capacity constraints, Claude is unable to respond to your message. Please try again soon."